**Worked example: "It's a week from Thursday"**

A user types, "Set a reminder for my doctor's appointment. It's a week from Thursday." The goal is for an application built on Claude with Amazon Bedrock to handle the request and answer, "OK, I will remind you." Custom tools, which are functions that you write and that run when Claude requests them, do the supporting work. The request breaks into three needs.

**Need one: what is now?** "A week from Thursday" only has meaning relative to the present. Claude might know the current date, but it may not know the exact time. A tool that gets the current date and time settles this.

**Need two: what date is meant?** The target date has to be calculated. Time-based addition is something Claude doesn't always handle well, especially when looking many days into the future. A second tool adds a duration to a date and time.

**Need three: how is it scheduled?** Claude has no built-in way to set a reminder. A third tool actually sets it.

Those three tools make up the reminder system: current date and time, duration addition, and reminder setting.

**One tool call, traced.** Take the first tool. Its JSON schema, the description of the tool, is sent with the call to Claude. Next in the flow is the ToolUse part, where Claude asks for the tool. The tool function then runs on your server and reads the clock. Last is the ToolResult part, where the timestamp is provided back to Claude. The order is schema, ToolUse part, tool function, ToolResult part.